Eric Liu, a product manager at Notion, closed his Q&A with Anthropic on Claude Managed Agents by framing what he saw as the question ahead: "how can humans become the reviewers of agentic work rather than directly the doers?" He did not limit the idea to Notion's own product, adding that he thinks the paradigm applies to a lot of AI.